**Q: I'm new to all this. What is the Claude Team plan actually for?**

It is Anthropic's plan for groups that want to use Claude together. The Claude Team plan lets a team create a workspace, and that workspace brings two things: increased usage for its members, and tools for managing users and billing. When the plan launched on May 1, 2024, Anthropic called it "the best way for teams across industries to leverage our next-generation Claude 3 model family." That family consisted of models including Opus, Sonnet and Haiku, and the "best way" description is Anthropic's own claim from launch day.